Authenticating a call and declaring its body format takes two headers when @claude's enterprise-search skill talks to a Glean backend: a bearer token taken from `GLEAN_API_TOKEN` and a JSON content type. The method is always `POST`, and the URL begins with `GLEAN_BASE_URL` followed by `/rest/api/v1/`.

```bash
curl -sS "${GLEAN_BASE_URL}/rest/api/v1/search" \
  -H "Authorization: Bearer ${GLEAN_API_TOKEN}" \
  -H "Content-Type: application/json" \
  -d '{"query": "vacation policy", "requestOptions": {"facetBucketSize": 10}}'
```

These conventions apply to every request in the skill's Glean Client REST API reference, found in anthropics/claude-tag-plugins.